To slim down its second request, a craft brewery's taproom assistant leaves out the tool definitions, tidies Claude's earlier reply into one sentence, and skips any keg lookup that failed.

All three trims depart from what the Claude API's follow-up request should contain after Claude calls client tools, the ones the app runs itself. The request is built in this order:

1. The earlier messages, kept.
2. An `assistant` message holding the response's `content` exactly as received.
3. A `user` message with one `tool_result` block for every `tool_use` block in that content. A failed lookup still gets its block, with `is_error` set to `true`.

The request is then sent with the same `tools` as the first one. If Claude asked about three kegs and one lookup failed, the user message contains three `tool_result` blocks.